When a decision depends on up-to-date limits, for example how many output tokens a Claude model allows or whether it handles structured outputs, a cached model table is the weaker reference. The stronger one is a live query. Current context windows, output limits and feature support (thinking, vision, effort, structured outputs and more) can all be read directly from the Claude Models API.